Long-running MCP calls on a thread can be canceled together, with their scripts ended and every open call of those scripts closed, even a call still waiting for your answer. Claude Managed Agents (beta, with async tools) does this under two conditions that must both hold: the session has reached the cap of its session budget, and nothing runs on that thread except these long calls, which are named MCP Tasks.